**I'm new to all this. Do Anthropic's terms allow its software to update itself without me doing anything?**

Anthropic addressed automatic updates in the revision of its Consumer Terms of Service that took effect on April 15, 2024. That revision clarified the terms about software updates, including that Anthropic may offer automatic updates to its software. The stated purpose was to ensure that users have access to the latest version.

The wording was "may offer," so it described something Anthropic can do and made no promise that every update arrives automatically. Automatic updates were also only one part of what was clarified about software updates, and Anthropic encouraged users to read the full updated Terms of Service.